Granted, the grant discovery plugin in the Claude marketplace, provides five tools. Its listing names them in this order:

- `search_grants`
- `get_grant`
- `search_funders`
- `get_funder`
- `get_past_winners`

Two of the names begin with `search_` and three begin with `get_`. Two names refer to grants, two to funders and one to past winners.